**I'm wiring up a call to Get Compliance Role. Do I pass the organization and role as query params or in a JSON body?**

Neither. The Claude API's Get Compliance Role endpoint takes both values as path parameters, meaning segments of the URL itself:

```
GET /v1/compliance/organizations/{org_uuid}/roles/{role_id}
```

There are two of them, and both are strings. `org_uuid` holds the organization UUID and follows `/organizations/`. `role_id` holds the role ID and follows `/roles/`. With shell variables, the full address reads `https://api.anthropic.com/v1/compliance/organizations/$ORG_UUID/roles/$ROLE_ID`. Once those two segments are filled in, the URL identifies exactly which role of which organization you want returned.